**A harder question arrives at turn forty**

Deep into a cached conversation on the Claude Messages API, a user asks something that deserves more work than the earlier turns did. Editing the top-level `output_config.effort` could invalidate all or part of the prompt cache. There is a route that preserves it: add a `system` message to `messages` that sets the new level. It is available only where the model supports it, and it is called per-message effort.